The approval notice has arrived, and a first-time proposal author assumes that his optional addition to the Model Context Protocol (MCP) will now appear in the right places without further effort. SEP-2133, the Final MCP extensions proposal created 2025-01-21, leaves a step for him. After an extension SEP (MCP's formal proposal for an extension) is approved, its author SHOULD produce a pull request that introduces the extension to the extension repository, an `ext-` prefixed repository in the modelcontextprotocol GitHub org, and references it in the main spec. From that point the approved extension MAY be implemented in additional clients, servers and SDKs. The keyword is MAY, so approval permits wider adoption without compelling it. SEP-2133 is kept as a record of the accepted design, with authoritative requirements in the current specification.